If an attempt to stop a thread in Claude Managed Agents (beta) produces no visible change, look at the thread's stop reason. An idle thread whose stop reason is `end_turn` or `budget_reached` is unaffected, because `user.interrupt` is a no-op in those two states. Idleness does not always mean the event is ignored, though. On a self-hosted environment, a session left `idle` by a worker's failure on its claimed work item responds to the interrupt by putting the work back in the queue.